A government opportunity lands on Soo-jin's desk at the engineering firm where she leads business development. Leadership meets on Thursday and wants one answer: chase it or let it go. She also needs to know whether the firm qualifies to compete and who holds the work today.

In the GovTribe plugin for Claude, the skill for this is govtribe-capture-workflows. It assesses government contracting opportunities and pursuit decisions. Its listed uses include bid/no-bid recommendations, eligibility and vehicle-access gates, opportunity fit, pipelines, incumbents and competitors.

Each of Soo-jin's questions maps to one of those uses. The chase-or-pass call is a bid/no-bid recommendation. Whether the firm qualifies falls under the eligibility and vehicle-access gates. The current holder of the work is the incumbent, and the other likely bidders are the competitors. The plugin's workflows use the GovTribe MCP server.